A localization engineer builds document locations from French and Vietnamese article titles pasted out of various editors. The titles contain accented letters and sometimes invisible characters, and she plans to use them when renaming memories in a Claude API memory store (beta).

Memory paths have character rules that apply here. A path must be in Unicode Normalization Form C and can be at most 1,024 bytes long. Control characters and format characters are forbidden, as are the line separator U+2028 and the paragraph separator U+2029.

Before sending the `path` parameter to the Update a Memory endpoint, she cleans each value with Python's standard library:

```python
import unicodedata

path = unicodedata.normalize("NFC", "/articles/café.md")
assert "\u2028" not in path and "\u2029" not in path
assert len(path.encode("utf-8")) <= 1024
```

She also strips control and format characters, which this snippet does not check.